# How to Manage Who an Organization-Owned Plugin Is For

Anthropic's organization Plugins API controls the audience of an organization-owned Plugin through installation settings, the records that say which members the Plugin is for. Three endpoints cover the work: one reads the settings, one writes a setting, and one removes it.

**1. Read the current settings.** Call List Plugin Installation Settings with the Plugin's ID:

```
GET /v1/organizations/plugins/{plugin_id}/installation_settings
```

The response lists the Plugin's installation settings with the most recently created one first.

**2. Set or change a setting.** Call Set Plugin Installation Setting:

```
POST /v1/organizations/plugins/{plugin_id}/installation_settings/{target}
```

This single endpoint handles both a new setting and a change to an existing one. It operates on one target per path, and that target is either the whole organization or one RBAC Group.

**3. Remove a setting.** Call Remove Plugin Installation Setting, which uses the same path as the previous step with a different method:

```
DELETE /v1/organizations/plugins/{plugin_id}/installation_settings/{target}
```

What this call removes is the Plugin's own installation setting for the named target, again the entire organization or a single RBAC Group.

The paths show the pattern. The listing call ends at `installation_settings` and returns the Plugin's settings together. The write and remove calls add `{target}` and act on the setting for that one audience. After a `POST` or a `DELETE`, repeating the `GET` from the first step shows the settings the Plugin holds, newest creation at the top.